Volunteers at a food bank plan pallet loads with a script that calls an older Claude model, one earlier than Opus 4.6 and Sonnet 4.6. Its author wants the model to reason first, within a set allowance, and pencils in 500 tokens. That number is too small.

Older models use the fixed-budget form of extended thinking in the Claude API, `thinking: {type: "enabled", budget_tokens: N}`. N must be at least 1024, and it must be smaller than `max_tokens`, so an equal value is also invalid. A valid TypeScript request looks like this:

```typescript
const response = await client.messages.create({
  model: MODEL_ID, // an older Claude model
  max_tokens: 16000,
  thinking: { type: "enabled", budget_tokens: 1024 },
  messages: [{ role: "user", content: "Split 340 cases across 6 pallets by weight." }],
});
```

The form should not follow the script to newer models. `budget_tokens` is deprecated on Opus 4.6 and Sonnet 4.6, and returns a 400 on Fable / Mythos 5/5.1/5.2, Opus 4.7+, Sonnet 5+ and Claude Haiku 5.5.